Four extra actions sit outside the default set that Claude receives for working in a developer-run browser. Without any opt-in, Claude has 27 actions, and `navigate`, `read_page`, `left_click`, and `screenshot` are among them. Enabling the optional ones adds the other four, for 31 in all. On Claude Platform these actions are called member tools, and together they make up the browser use tool, declared with the type `browser_toolset_20260801`.